**Q: I assumed flags only last for one run, but I typed `--max-findings 3` yesterday and my reviews in Claude Code still stop at three. What gives?**

That particular flag is sticky. `--max-findings` sets how many findings `/code-review` reports, and later reviews reuse the value you typed until you reset it. To return to the review's usual limit, run:

```text
/code-review --max-findings default
```

The exception is non-interactive mode. A value passed in a `-p` run isn't remembered, so a script that sets its own limit through `claude -p` leaves your later reviews unaffected. The `--max-findings` flag, including its `<n>`, `all` and `default` forms, requires Claude Code v2.1.288 or later.